The `.claude-plugin/` folder of a Claude Code plugin is for `plugin.json`, the manifest, and nothing else. Components saved inside it, such as skills or hooks, don't load. They belong under the plugin root, next to that folder. The plugin root means the plugin's own directory and not `~/.claude/` itself. Because of that, a file of MCP server definitions saved at `~/.claude/.mcp.json` doesn't load.